Resolved review threads on a GitHub pull request still carry top-level comments, and for that reason a REST-based count of unresolved threads comes out wrong. The stated remedy is to use GraphQL alone: query `repository.pullRequest.reviewThreads(first:100){nodes{isResolved}}` and count the entries showing `isResolved: false`. Both the explanation and the method come from the project-artifact skill in the anthropics/claude-plugins-official repository, which applies them when building status pages for PR-driven projects.